Ten tools make up a Claude marketplace connector for M&A data rooms. Six of them start with `get_`: `get_all_deals`, `get_data_room_index`, `get_deal`, `get_deal_activity`, `get_deal_contents` and `get_document_insights`. The other four are `ask_deal_ai`, `create_document_request`, `search_deal_contents` and `submit_question`. This tool set belongs to the MCP server called Intralinks DealCentre AI, which links Claude to Intralinks' dealmaking platform.